**Schema validation in MCP elicitation**

The schema in a form mode elicitation request is what a Model Context Protocol (MCP) client checks the user's answers against. Elicitation lets a server ask the user for input, and in protocol version `2026-07-28` the client validates the response against the server's schema before returning it. Consider this property of a `requestedSchema`:

```json
"seatPreference": {
  "type": "string",
  "enum": ["window", "aisle", "no preference"]
}
```

The client builds its input form from the schema and checks that the seat answer is one of the three listed strings before it goes back to the server.